AWS's zero data retention (ZDR) program on Amazon Bedrock might not include every model that your Anthropic ZDR terms cover. So before setting an account's retention mode to `none`, check each model you use. The check is the request under "Check a model's effective mode and allowed modes" in AWS's data retention guide (https://docs.aws.amazon.com/bedrock/latest/userguide/data-retention.html), and only the `bedrock-mantle` endpoint has it. Claude Fable is handled differently: for an account or project serving it, keep the current mode and contact your Anthropic account team.